**What pre-resizing solves and what it leaves to do**

Pre-resizing is the practice of sending the Claude API an image already scaled to the size Claude would process it at: the largest aspect-preserving size within the called model's long-edge and visual-token (image cost) limits. It is more reliable than rescaling coordinates afterward, because the coordinates Claude returns apply unchanged to the image you sent. One step remains if the marks belong on the original file. Clamp each point to the resized dimensions, then compute `x_original = x * original_width / resized_width` and the equivalent for y.